A sales coordinator opens connector settings in Claude Desktop on 3P (third-party) after Claude couldn't bulk-delete some duplicate contacts. Next to the delete tool she reads that it is blocked by her organization, and she files a ticket asking whether the connector is broken.

It isn't. Her administrator gave that tool the value `"blocked"` in `toolPolicy`, the per-tool approval setting that an entry in `managedMcpServers` can carry:

```json
"toolPolicy": {
  "bulk_delete_contacts": "blocked"
}
```

The tool name above is an example; the real one must match what the MCP server lists. A `"blocked"` value removes the tool from Claude's session, and connector settings show it as blocked by the organization. Since managed policies take precedence over user grants, the coordinator can't restore it herself, and only a change to the managed configuration would bring it back.